**Runbook: Response Deadlines for Cyber Verification Program Grant Holders**

A grant under Anthropic's Cyber Verification Program (CVP) comes with fixed response times at every access level. This runbook sorts them by trigger.

**Trigger: you have a security incident.** Report it to Anthropic within 24 hours.

**Trigger: you suspect a breach or misuse involving the grant.** Report it within 72 hours, unless it is a security incident, which falls under the shorter limit. Reports of either kind can go to your Account team contact, which is one of the accepted channels.

**Trigger: Anthropic identifies abuse.** Investigate within 48 hours and work with Anthropic on remediation.

**Trigger: Anthropic sends a misuse inquiry.** Respond within seven days.

**Trigger: Anthropic asks for proof.** Under Ongoing Review, Anthropic may request evidence that you comply with the CVP Security Requirements.

**Trigger: your organization changes.** Notify Anthropic within 30 days of a material change to security posture, ownership, headquarters, or security contact.

**Who receives alerts.** The customer must give Anthropic a named security contact. That person may receive security and misuse alerts and has to be able to act on them.

**Example.** A misuse inquiry arrives on a Monday, so the response is due within seven days. On Tuesday the team's own review raises a suspicion of misuse involving the grant, which must be reported within 72 hours. The named contact leaves the company that month, and Anthropic must hear of the change within 30 days.

**If an individual holds the grant.** Individuals, who are eligible for Defense Access only, are bound by Incident Reporting, Cooperation, and Ongoing Review from the All Access Levels requirements. The 24-hour, 72-hour, 48-hour, and seven-day limits therefore apply to them too.